**Glossary entry: `schema_enforcement_failed`**

`schema_enforcement_failed` is one of the values that the `stop_reason` field of a Claude API response can hold. It belongs to structured outputs, the feature that constrains Claude's JSON output or strict tool input to a JSON schema. When the value appears, it indicates one of the rare cases in which the response didn't match the schema that the request supplied. Models later than Claude 5.5 are the ones that can report a mismatch through this stop reason.